**Surely Claude is opt-in per Slack channel, so I have to send `enabled: true` everywhere?**

It's the other way around. In the Claude Tag API (beta, Claude Enterprise organizations only), the boolean `enabled` setting controls whether Claude is on, and it falls back to `true` when no level sets it. The levels, nearest first, are the channel, its workspace and your organization's Slack defaults, and the nearest one with a value wins. You need an explicit `true` on a channel when the value it would inherit is `false`. To opt a channel out, send:

```json
{"settings": {"enabled": false}}
```

The C# and Go SDKs spell the setting `Enabled`, and a channel's page in claude.ai shows it as **Enable Claude Tag in this channel**.